One pivotal trial plus bridging studies is the typical clinical package for a modified approved drug, with bioavailability/bioequivalence (BA/BE) studies, dose-ranging, or pharmacokinetics in a new population offered as examples. The exact requirement depends on what was changed, and for some aspects the applicant may draw on the Reference Listed Drug's safety and efficacy data. This account of the FDA's 505(b)(2) pathway is the one given by the clinical-trial-protocol skill, a Claude Code skill published by Anthropic in the anthropics/healthcare GitHub repository.